Before a document or dataset can serve as a resource in a Claude Managed Agents session, it is sent to the Claude Platform Files API. Over raw HTTP, the method is `POST` and the path is `/v1/files`, with no file ID in the path. Code that uses the SDK does the same thing through the beta method below, written in TypeScript-style syntax, where `file` is the file being uploaded:

```ts
await client.beta.files.upload({ file });
```